Manifests determine what gets deleted for one type of old install when a Claude Enterprise organization replaces an MCP tunnel that shows "This is a beta tunnel". The deletion waits until these commands have cleared the gateway pods:

```bash
kubectl -n mcp-tunnel scale deployment/mcp-tunnel --replicas=0
kubectl -n mcp-tunnel wait --for=delete pod --timeout=330s \
  -l app.kubernetes.io/instance=mcp-tunnel,app.kubernetes.io/component=gateway
```

No `&& helm uninstall` is attached. The resources to remove from the cluster are those in the old install's manifests, not those of `mcp-tunnel-3`. This path is for installs deployed with `kubectl apply`.